`/regulatory-legal:matter-workspace switch <slug>` changes the active matter in the regulatory-legal plugin of anthropics/claude-for-legal. A slug is the lowercase, hyphenated name of a matter's folder. The skill gives Claude three steps: confirm that `matters/<slug>/matter.md` exists, and offer `/regulatory-legal:matter-workspace new <slug>` if it doesn't; edit the `Active matter:` line in the practice-level CLAUDE.md to read `Active matter: <slug>`; and show the user the matter.md summary so they can confirm they are on the right matter.

```
/regulatory-legal:matter-workspace switch acme-msa-2026
```